**Decision Guide: Checking the Representations in the claude-code-playground CLA v2.2**

Anthropic, PBC requires a signed Contributor License Agreement (CLA) on file from each contributor to the claude-code-playground project, in order to clarify the intellectual property license that comes with contributions. The questions below follow the representations, or statements of fact, that a signer makes in the Individual CLA v2.2. According to the repository's README, outside contributions are not accepted yet.

**Are you legally entitled to grant the license?** Section 4 (Legal Entitlement) has you represent that you are.

**Does an employer have rights to intellectual property you create that includes your contributions?** If so, you represent that one of these is true:
- You have received permission to make contributions on that employer's behalf.
- The employer has waived such rights for your contributions to Anthropic, PBC.
- A separate Corporate CLA has been executed between the employer and Anthropic, PBC.

**Is each contribution your original creation?** Section 5 (Original Creation) has you represent that it is. Submissions on behalf of others are governed by section 7 instead.

**Are you personally aware of a third-party license or other restriction tied to any part of your contributions?** If so, your submission must include its complete details, since you represent that it does. Related patents and trademarks are among the restrictions meant.

**Do you plan to use your contributions elsewhere?** The agreement says it leaves unchanged your rights to use your own contributions for any other purpose. You reserve all right, title, and interest in them, except for the license granted to Anthropic, PBC and recipients of software it distributes. The CLA describes itself as protection for the contributor along with the company and its users.